**Where do our replies live, and who can touch them?**

A craft marketplace runs a Claude-based listing helper and holds its own Amazon S3 bucket. Its developer assumed that everything about reviews landed in one folder and planned a single access note for it.

Under Enterprise Frontier Safeguards (EFS) on Claude Platform, review files use four prefixes, and Anthropic's review role treats them differently:

- `review-cases/`: the role writes, reads and lists these.
- `review-summaries/` and `review-notices/`: the role writes them but has no `s3:GetObject` grant to read them back.
- `review-responses/`: the customer's own responses, which the role reads and lists.

The marketplace's replies therefore belong under `review-responses/`. The review role has no way to write, change or delete anything there, so the access note needs a separate line for that prefix.